**I'm new to Cypress and nervous about getting made-up API methods. Where does Claude's Cypress plugin look things up?**

Documentation lookups are the job of the `cypress-docs` skill in the Cypress plugin for Claude. It searches the official Cypress documentation, at docs.cypress.io and cypress.io, and extracts information from it. Two instructions in the skill bear on your worry. First, it tells Claude to prefer the LLM markdown found under `/llm/*`. Second, it tells Claude to refuse claims about the Cypress API or Cypress behavior that have not been verified. In the skill's own wording, the instruction is to "refuse unverified API or behavior claims."